The "Connectors" tab in Claude settings is where a user links Slack to Claude, but this is possible only after an admin has enabled the feature for the organization. When Anthropic launched it on October 1, 2025, eligibility covered customers on the Claude Team and Enterprise plans, provided they had installed Claude in the Slack app. The feature governed by these conditions is the Slack connector.